Some workloads involve a great many Claude requests whose answers nobody is waiting to read in real time, such as summarizing a large set of articles for later use. For that kind of job, the requests can be processed asynchronously. The Claude Platform feature meant for high volume without a real-time requirement is batch processing.